YAML's `>` block syntax lets an Agent Skill's `description` span several lines in `SKILL.md` frontmatter. The field name is followed by `>`, and the text continues on indented lines beneath it:

```yaml
description: >
  Analyze CSV and tabular data files — compute summary statistics,
  add derived columns, generate charts, and clean messy data. Use this
  skill when the user has a CSV, TSV, or Excel file and wants to
  explore, transform, or visualize the data, even if they don't
  explicitly mention "CSV" or "analysis."
```

The description must still stay under the 1024-character limit of the Agent Skills specification.